The Slack × Claude Managed Agents quickstart in anthropics/claude-quickstarts uses one command to provision and another to run its server:

```bash
ant apply --yes agents environments
bun run dev
```

Provisioning is run from the quickstart directory and needs ant 2.0 or later. It creates the agent from `agents/slack-assistant.md` and the environment from `environments/slack-assistant.yaml`, then records their IDs in `claude-lock.json`, which `src/resources.ts` reads. Running it again pushes file edits onto the same resources.